Priya leads an on-call rotation split between New York and Lisbon, and she wants to know whether her morning error report will shift by an hour when the clocks change. It comes from the Sentry triage quickstart (`managed-agents/sentry` in `anthropics/claude-quickstarts`), where a Claude Managed Agents deployment starts sessions on a cron schedule.

The quickstart's `skill.md` says the schedule follows wall-clock time. `0 9 * * 1-5` in `America/New_York` fires at 9:00 AM Eastern regardless of daylight saving time (DST), so her weekday report keeps its New York hour all year.

The edges are the changeover days. A time that doesn't exist on spring-forward day is skipped, and a time that occurs twice on fall-back day fires twice. If Priya moves the job overnight and a skipped or doubled run matters, she should schedule outside 1-3 AM local or use UTC.